# Troubleshooting: unexpected results from Claude Security jobs in GitHub Actions

These answers follow the CI guide of the Claude Security plugin for Claude Code. The `fail_on` input selects which findings fail the pull request job.

**The job failed although `fail_on` is `never`. Why?**
That value does not excuse a broken scan. The job still fails if the scan fails, runs outside auto mode, or reports less than the job's `scan_effort`. It also fails when no complete report is left, with one exception for a pull request that changes no files.

**What happens when the report is unverified or the scan lost agents?**
Either condition fails the job under all `fail_on` values other than `never`.

**Does a pass prove that everything was scanned?**
No. A scan of a sparse checkout can pass, and so can a scan that skipped a top-level folder.

**The latest run did not report an earlier finding. Why does it still count?**
A finding commented by an earlier run can keep counting, at the severity it had then, when the new run neither reports it again nor finds it fixed. It stops counting when the commented lines change and their code leaves the diff.

**Will an old flaw fail a new pull request?**
Not by itself. Flaws that the review's agents judge older than the pull request do not fail the job on their own.

**Why did a pull request from a fork fail?**
That is the default for any branch in another repository. Such an author needs no push rights but could steer the scan to run the branch's code and spend your model credential.

**Why did the scheduled scan job fail after an app changed the `cron` line?**
GitHub usually runs a schedule as whoever last changed that line. When that is an app, such as a merge queue, the job fails unless `allowed_bots` names it.